A health journalist on deadline reads that a drug was approved and wants to confirm it from the original regulatory document. He has no training in database queries and would prefer to type an ordinary question.

The listing for Maven Bio, a plugin in the Claude marketplace, says that users ask in plain language. Claude then takes three steps: it resolves the entity, meaning it identifies which drug, company or other record is meant; it pulls canonical records, the standard entries for that entity; and it reads the primary source. One example in the listing fits his case directly: a claim about an approval traces back to the FDA letter itself. Another example covers a broader question, since a landscape query returns the programs in a given indication.